Revenue divided by ad spend, known as return on spend, is a metric only for commerce businesses whose purchase tracking is reliable. The figure that matters, cost per closed job, depends on CRM (customer relationship management) data and is often not available. The working number is cost per result, and it means something only when every campaign defines a result the same way. Anthropic's Small Business plugin states these limits in the diagnostics reference of its ad-manager skill.